**Q: I came across something called xTiles while looking at add-ons for Claude. What is it, and how do I get it?**

xTiles is a plugin listed in the Claude marketplace at claude.com/marketplace/plugins/xtiles, where it carries the tagline "Projects that keep Claude in context." To install it, use the "Add to Claude" link on that listing page, which opens in a new tab. The listing describes the plugin as working in two directions: it turns a conversation with Claude into an xTiles project, and it pulls an existing xTiles project back into the chat with its current state. The same page names the 24 tools that the plugin offers, each starting with `xtiles_`.